**Our Microsoft Foundry deployment of `claude-opus-5-6` is called `team-a-opus`. Should agents on the self-hosted Claude Managed Agents server use that name as their model?**

Keep the Claude API ID, `claude-opus-5-6`, in the agents, and map it in the server's settings. A request to Foundry names a deployment, and the server sends the model ID as the deployment name. When a deployment is named differently, `inference.model_id_overrides` supplies the right name:

```yaml
inference:
  provider: foundry
  foundry:
    resource: my-resource
  model_id_overrides:
    claude-opus-5-6: team-a-opus
```

A deployment whose name matches the model ID needs no override. The mapped deployment must be the same model, because the server builds each request for the model that the agent names.